**Q: We push connectors through `managedMcpServers`. When a user switches to standard Claude Desktop, do those come along?**

Almost none of them do. On a device where the migration to Claude Enterprise isn't turned on, standard Claude Desktop loads only one thing from your `managedMcpServers` entries: a built-in Microsoft 365 connector set in the device's managed profile. Your other entries aren't loaded in standard mode.

User additions stay behind too. Standard Claude Desktop doesn't load the connectors, plugins, or extensions that users added outside **Code** in Claude Desktop on third-party (3P). **Code** is different, because its plugins and MCP servers live in `~/.claude/` and `~/.claude.json`, which both modes share.